**The MDM profile after a move to the Enterprise Admin Console**

An MDM (mobile device management) profile plays a much smaller part once a user signs in and moves the device from the profile's configuration to the Enterprise Admin Console's configuration. From then on, Claude Desktop on third-party (3P) takes only a few keys from the profile. That limit holds even where the console leaves a setting unset. The move itself requires Claude Desktop 2.37337.0 or later.